Will incremental responses work on a given cloud and a given Claude model? For the model, the answer is yes in every case. For the platform, it is yes on the Claude API, Microsoft Foundry, Claude Platform on AWS, Amazon Bedrock including its `bedrock-runtime` endpoint, and both the Anthropic managed and Google managed variants of Claude Models on Google Cloud. The capability is Messages API message streaming. Anyone targeting `bedrock-runtime` should note that plain server-sent events are not what that endpoint streams.